**On the DCF sensitivity chart in the initiating-coverage skill, WACC runs across the horizontal axis and growth runs down the side, doesn't it?**

It is the other way around. In Task 4 of the initiating-coverage skill (equity-research plugin of Anthropic's anthropics/financial-services repository), weighted average cost of capital (WACC) values are the rows on the y-axis, and terminal growth rates are the columns on the x-axis. The price-per-share matrix from the discounted cash flow (DCF) valuation goes into a pandas DataFrame arranged that way:

```python
df = pd.DataFrame(dcf_sensitivity,
                  index=[f'{w}%' for w in wacc_values],
                  columns=[f'{g}%' for g in terminal_growth])
fig, ax = plt.subplots(figsize=(8, 6))
```

The figure is 8x6, its title is "Figure 28 - DCF Sensitivity Analysis ($/share)", and the output file is `chart_28_dcf_sensitivity_heatmap.png`.